A maintenance planner's work-order system is not hooked up to Claude. She assumes this only weakens help with breakdowns and wants to know if anything else loses out.

The `onboarding` skill of the Claude for Manufacturing plugin uses this case as its own example. Without a CMMS connector, meaning a link to the maintenance system, `breakdown-diagnosis` is affected, and so is the maintenance-work-orders-in-progress line of `daily-production-report`, among others.

She would see these on the gaps list, the skill's report of what is still missing after setup and how each skill degrades as a result. The rule for that list reads: "Name every affected skill the map lists, not only the most affected one". The map is the degradation map in `reference/config-profile.md`, and Claude is told to generate the list from it.